**Direct address versus third-person description for advisor instructions**

An instruction such as "Advisor: please keep your guidance under 80 words" is followed far more dependably than a sentence that merely describes, in the third person, how advice ought to look. The reason is how context reaches the consulted model: system prompt and user messages both arrive as quoted material about the task that another model, the executor, is performing. This applies to the advisor model in Claude Platform's beta advisor tool, type `advisor_20260301`.